**Exposing an async Python function as an MCP tool**

To let an LLM call one of your Python functions through a Model Context Protocol (MCP) server, write it as `async def` with type hints and a docstring. In the Python MCP SDK (2.4.0 or higher), the `MCPServer` class uses both to generate the tool definition. A title and a set of annotations can be attached as well. Annotations are hints, not guarantees, and a host should rely on them only for servers it trusts. The decorator that registers the function is `@mcp.tool(...)`, where `mcp` is the server instance.

```python
WEATHER_TOOL_ANNOTATIONS = ToolAnnotations(
    read_only_hint=True,
    destructive_hint=False,
    idempotent_hint=True,
    open_world_hint=True,
)

@mcp.tool(title="Get Weather Forecast", annotations=WEATHER_TOOL_ANNOTATIONS)
async def get_forecast(
    latitude: Annotated[float, Field(ge=-90, le=90, description="Latitude of the location")],
    longitude: Annotated[float, Field(ge=-180, le=180, description="Longitude of the location")],
) -> Annotated[CallToolResult, Forecast]:
    """Get weather forecast for a location."""
    ...
```